Following a colleague's notes, an engineer at a podcast hosting service looks for a switch that lets the deployment fetch its own credentials when connecting a Claude agent to a private analytics MCP server. Her screen shows a notice where the switch should be.

That switch is **Set up programmatic access**, in the Claude Console's **Create tunnel** dialog for MCP tunnels on Claude Platform (research preview, access by request). It appears only if your role can manage federation rules, the Workload Identity Federation rules that programmatic access relies on. Without that permission, the Console shows a notice in its place, and the tunnel stack running in your network uses the manual flow, where you handle the tunnel token and CA certificate yourself.

Even when visible, the toggle is off by default and must be turned on. The rest of the create flow is the same either way.